**What does the pull request check behind a Claude Code `Edit|Write` policy hook look like? A minimal example would help.**

It can be a short workflow that checks out the code and runs the script that the hook runs. This is Claude Academy's example for an API policy:

```yaml
name: API policy
on: pull_request
jobs:
  check-endpoints:          # a required check in branch protection
    runs-on: ubuntu-latest
    steps:
      - uses: actions/checkout@v4
      - run: scripts/check-endpoints.sh claims-api/routes/*.py
```

The workflow triggers on `pull_request`, and its one job, `check-endpoints`, passes every Python file in `claims-api/routes/` to the script. Make that job a required check in branch protection. The workflow is needed because an `Edit|Write` hook does not fire when a shell command rewrites a file.